Her train is about to enter a stretch of tunnels, and a developer has a terminal attached to an agent that is indexing a genealogy site's scanned parish records. She wants to close the laptop but fears throwing away two hours of work.

The Anthropic CLI's `ant beta:sessions connect` only attaches a terminal to a Claude Managed Agents session, and leaving it is a detach. Ctrl+C detaches, and so does Ctrl+D when the input line is empty. The session keeps running either way. When she is back online, the same command reloads the full history and follows new activity again:

```sh
ant beta:sessions connect sesn_011CZkZAtmR3yMPDzynEDxu7
```

Stopping the agent's current work is a different key: Esc sends `user.interrupt`. If the session has become `terminated` or been archived in the meantime, the reconnected view is read-only.